The Vanta plugin lets users ask Claude questions about their compliance status, understand which tests need attention, and draft infrastructure fixes without leaving where they work. Its listing in the Claude plugin marketplace describes how the roles are divided: Vanta remains the source of truth, while Claude acts as an orchestrator for security and compliance workflows.